`result: "satisfied"` on a `span.outcome_evaluation_end` event closes an outcome in Claude Managed Agents (beta): the value is terminal for that rubric-graded task, and the session moves to `idle`. Its counterpart, `result: "needs_revision"`, keeps the loop going, with the agent starting another iteration. The grader feeds per-criterion gaps back to the agent, so the client has no need to send a "keep going" message after `needs_revision`.